A band manager has a one-line idea for a musician's promotional page and no design brief. He also needs a larger site for a rehearsal space that takes reservations. He doubts that short descriptions will be enough.

Anthropic's case study of Rocket (Rocket.new), which generates websites with Claude, covers both kinds of request. It reports that a single-sentence prompt for an indie electronic artist's landing page returns a complete site with animations, embedded audio tracks and a visual language that matches the genre, requiring very few follow-up prompts.

For more complex requests, Rocket generates multi-page websites with booking flows, forms and navigation. It makes design decisions about fonts, color schemes and layout based on the context it infers from the prompt. "Even if a user puts in a one-liner, we're able to generate an intuitive result," said CEO Vishal Virani.